Whether a Claude API cost lever helps depends on the shape of the workload, and most levers will not fit a given one. Anthropic's cookbook example bore this out: no numeric work meant code execution was not useful, short loops ruled out compaction and context editing, and small tool schemas ruled out tool search. Each of the nearest contenders on cost lost a correct answer. The step that shows where the money goes before any lever is chosen is the cost profile.